**Q: A teammate wants human sign-off on every file write and page fetch by our ticket-answering agent in Claude Managed Agents. Overkill?**

With a small enough tool set, yes. In Claude Managed Agents (beta), a support agent that reads tickets can run on three built-in tools:

- `read` on `always_allow` and `write` on `auto`, for its draft
- `web_fetch` on `auto`, with `allowed_domains` listing only the help center, such as `help.example.com`

The `auto` policy lets the server allow, deny or pause each call, while `always_ask` holds every call for approval. Neither `write` nor `web_fetch` needs `always_ask` in this setup. If a customer's ticket steers the agent into using them, the agent can only change files in the sandbox or open help center pages.